# Review comments: a runbook for PHI on the Claude API

The quoted lines come from a draft runbook about HIPAA readiness, Anthropic's arrangement for handling protected health information (PHI) under a Business Associate Agreement (BAA).

> "Test each feature once. If the API doesn't return a 400, mark it as covered."

Please remove this test. HIPAA-enabled organizations can get a `400` for ineligible features, but a request going through proves nothing about coverage. The signed BAA is the official authority. Have the reader consult it before any PHI is sent, along with the HIPAA Implementation Guide (covered features, configuration and compliance requirements), Anthropic's feature eligibility table, and the PHI handling guidelines that limit where PHI can appear.

> "For Covered Models, send PHI to an EFS workspace, since it has zero data retention."

This is not allowed. Covered Models, such as Claude Opus 5.6, require 30-day retention unless the organization qualifies for zero data retention (ZDR). Enterprise Frontier Safeguards (EFS) does let a qualifying organization use them under EFS ZDR, which is in beta. EFS isn't covered under the BAA, though, and PHI must not go to a workspace that uses it.

> "Otherwise, enable 30-day retention and continue."

Add a condition. Where the BAA covers PHI only under ZDR, a workspace with 30-day retention must not carry PHI. The route for PHI with such a model is a separate HIPAA-ready organization, requested through Anthropic support or the account team. No PHI moves until they confirm readiness.

> "Custom BAA terms can be accepted in the Claude Console."

The Console path uses the standard BAA. Negotiated or custom agreements go through the Anthropic sales team, and Anthropic executes the agreement and enables HIPAA readiness.